`events.stream` runs before `events.list` in the Python SDK form of the Claude Managed Agents (beta) consolidation pattern, which merges live and historical session events. History events are recorded in `seen` and yielded, except those with no `processed_at`: they are still queued, and the stream sends them once processed. Stream events pass only when their ID is new.

```python
def connect_with_consolidation(client, session_id):
    stream = client.beta.sessions.events.stream(session_id=session_id)
    history = client.beta.sessions.events.list(session_id=session_id)

    seen = set()
    for ev in history:
        if not ev.processed_at:
            continue
        seen.add(ev.id)
        yield ev
    for ev in stream:
        if ev.id not in seen:
            seen.add(ev.id)
            yield ev
```